**Q: Pursuit plugin for Claude: how many tools, and which ones look things up?**

The Pursuit plugin, listed in the Claude marketplace for teams that sell to the public sector, lists 24 tools. Five of them are search and query tools:

- search-entities
- search-contacts
- search-documents
- search-api
- query-graphql

Three more are retrieval tools, each with a name that begins with "get":

- get-document
- get-entity-research
- get-radar-profile

The other 16 include tools such as run-research, create-product and invite-user. Pursuit's listing gives the tools by name only, without descriptions or parameters.